An analyst preparing a replication report wants to write that his BrowseComp run matches Anthropic's setup exactly. He ran the Claude Cookbook's agentic search harness (Python SDK, Messages API, `claude-sonnet-5-5`) with the settings it came with and wonders whether that claim is safe.

Two values need checking first. A strict reproduction requires the exact effort tier and the exact compaction trigger at which BrowseComp was reported. Effort tells Claude how hard to work, and the compaction trigger is the setting that sets off server-side compaction of the conversation history. Both are listed in the Claude model card for the model being tested, so he should look them up there and set the harness to match before running BrowseComp-1266.

For a run that doesn't have to be a strict reproduction, the harness's own configuration values are a good default. The tools, betas and agent loop need no changes either way.